Anthropic runs a daily check on buckets that Claude API organizations use as customer-owned storage, known in the Admin API as External Storage. That check is the sole trigger for two organization webhook events (beta), and you can't request a test delivery of either. A failing result leads to `external_storage.failed`. A later passing result, coming after the failure event went out, leads to `external_storage.recovered`.